# Old conversations keep their `system` and `tools`

A release revises an agent's system prompt and tool list while many `claude-opus-5-6` conversations are in progress. Each of those should go on receiving the `system` and `tools` it had on its most recent successful request. New information belongs in an update placed at the end of the conversation, not in edits to earlier content. Code that keeps editing exposes fresh conversations to the same failure. Following both practices is part of the append-only fix for the Claude API's preserved-thinking error "The block is bound to a different conversation."